**Q: None of the existing tool groups in the agent-sdk-workshop breakouts fit my use case. Should I define new tools in my breakout's `config.py`?**

New tools go in the shared library instead. In anthropics/agent-sdk-workshop, the workshop materials for the Python Claude Agent SDK, such a group is called a tool category, and you add one by editing `02-breakouts/_shared/tool_library.py` in three steps:

1. Define `@tool`-decorated async functions.
2. Bundle them with `create_sdk_mcp_server`.
3. Add them to the `TOOL_CATALOG` dict at the bottom of the file.

The bundling step looks like this:

```python
my_server = create_sdk_mcp_server(name="...", tools=[...])
```

A breakout's `config.py` only chooses among categories through `TOOL_CATEGORIES`. This is maintainer work: attendees read `@tool` code in the repo but never write it during the session.